On a publisher's internal wiki lives a savings calculator for its book-blurb generator, filled in with per-model numbers when the Claude API integration was first built. A new developer is about to use it to estimate what a round of optimizations would save.

The stored numbers may well be stale, because per-model cost figures for Claude change with each model release. Before sizing any saving, the developer needs to fetch Anthropic's Pricing page and Cost Optimization page. In the claude-api skill's `cost-optimize` workflow, that fetch is a required part of Step 0, not background reading.

There is also a rule for conflicts. The skill's cost guide quotes some measured figures, and wherever a fetched page differs from such a figure, the page wins. Even refreshed numbers remain directional until changes have been validated against the project's own eval.